**Isn't `registerAppTool` the function for registering an app tool?**

I want Claude to update my MCP App's UI while it's open. The MCP Apps SDK has `registerAppTool`, which sounds like exactly that, so I assume it's the one.

**Answer:** The name is misleading for your purpose. The MCP Apps SDK has two look-alike functions that run in different places:

* `registerAppTool` belongs on your server. It registers the tool that opens the view, meaning the rendered instance of your UI in Claude.
* `app.registerTool` belongs in the view's script. It registers an app tool, the kind Claude calls to change what the open app shows.

You want `app.registerTool`, the one that runs in the view. It requires `@modelcontextprotocol/ext-apps` 1.7.0 or later. Keep in mind that app tools aren't available in every organization or conversation.